**Annotated listing: a complete Claude call in C#**

The program below asks Claude for a haiku through the Anthropic C# SDK, which runs on anything that supports .NET Standard 2.0 or later and offers `IChatClient` integration besides the direct client shown here.

```csharp
using System;
using Anthropic;
using Anthropic.Models.Messages;                                          // (1)

AnthropicClient client = new() { ApiKey = "my-anthropic-api-key" };       // (2)

MessageCreateParams parameters = new()                                    // (3)
{
    MaxTokens = 1024,
    Messages = [new UserMessageParam { Content = "Write a haiku about rain" }],
    Model = Model.ClaudeOpus5_6,
};

var message = await client.Messages.Create(parameters);                   // (4)

foreach (var block in message.Content)                                    // (5)
{
    if (block.TryPickText(out var textBlock))                             // (6)
    {
        Console.WriteLine(textBlock.Text);
    }
}
```

1. Code that builds a Messages request imports `Anthropic.Models.Messages` alongside `Anthropic`.
2. An object initializer sets client options by hand. This style doesn't exclude environment variables: a program may set one option in code and let another arrive through the environment.
3. `MessageCreateParams` describes the whole request. Here it holds a token limit in `MaxTokens`, a list with one `UserMessageParam` in `Messages`, and the model in `Model`. An object of this type can also be handed to `client.Messages.CreateStreaming`.
4. `Create` is awaited and delivers the full response in one piece.
5. The response's `Content` property is a collection of blocks rather than a single string, which is why the code loops.
6. `TryPickText` returns true for a text block and places it in the `out` variable. The words of the haiku are in `textBlock.Text`, and a block that isn't text is passed over by the `if`.